**Q: Wrote a mod in a local folder. How do I run it in Claude Code?**

Start Claude Code with the `--plugin-dir` flag pointing at the mod's directory. If the mod lives in a folder named `gallery`, go to the directory that holds that folder in your shell and run:

```bash
claude --plugin-dir ./gallery
```

Substitute your own directory name if it differs. Because `./gallery` is a relative path, run the command from the parent directory rather than from inside the mod. Once Claude Code is up, type the mod's command at its prompt. For a mod that adds `/gallery` and draws `Plain text` in a pane, running `/gallery` opens a pane with that text in it.